**How Claude addresses a subagent after it has finished**

Messaging or resuming a finished subagent by name is possible in Claude Code once that subagent has been made addressable. The condition is a session launched with agent teams enabled. Claude can then label a subagent at its own initiative, with no confirmation from you beforehand, by supplying the `name` parameter when it calls the Agent tool.